**Q: I keep pasting chunks of my code into Claude and it never sees the whole picture. Is there a better way to give it my codebase?**

If the code lives on GitHub, use Claude's GitHub integration. It connects your GitHub repositories directly to Claude, which gives Claude comprehensive context for software development tasks and helps it understand and assist with your codebase. You add a repository by selecting it from a list, then choose the files and folders that matter.

The integration works in two places: an individual chat, where you attach content to a message, and a project, where the content joins the project knowledge. You can add several repositories to one chat or project, provided that they fit within Claude's context window.